**Q: How does the Zoom `VirtualMic` test tone stay continuous across chunks, and how loud is it?**

`GenerateSineWave`, a helper in the Windows Video SDK `VirtualMic` example from the Zoom plugin in Anthropic's knowledge-work-plugins repository, keeps a static `phase` counter. After filling a chunk, it advances the counter by that chunk's sample count, so the next call picks up where the wave left off. Each 16-bit sample is `amplitude * sin(2π * frequency * t)`, and the amplitude is 16000, which the code comments as about 50% volume.

```cpp
short* samples16 = reinterpret_cast<short*>(buffer);
static int phase = 0;

const double amplitude = 16000;  // ~50% volume
const double twoPi = 2.0 * 3.14159265358979323846;

for (int i = 0; i < samples; i++) {
    double t = (double)(phase + i) / SAMPLE_RATE;
    double value = amplitude * sin(twoPi * frequency * t);
    samples16[i] = (short)value;
}

phase += samples;
```

`SAMPLE_RATE` is 32000.